**Q: We're about to roll out Claude Enterprise, and my instinct is to set spending limits on day one before anything else. Is that the recommended order?**

It isn't. In its August 2026 cost guide, Anthropic generally suggests working through Claude Enterprise's cost controls in this order:

1. Access gating, which determines the groups and custom roles that can use products like Claude Code and Claude Cowork.
2. Model controls, which set the models a team can access and the model a new conversation starts on.
3. Hard spend caps, which place ceilings on usage.

Caps come last because, as Anthropic explains, it is hard to set a sensible limit before you have seen a month of real usage. The advice is to set them once you know your baseline.